**Q: As Primary Owner of a Claude Enterprise organization, what levers do I have over connectors?**

You have three, and an Owner has the same ones. First, you choose which connectors (links from Claude to applications like a drive or wiki) get added to your organization. Second, you set per-group scoping, meaning which groups receive each connector. Third, you set the access depth, read-only or read-write, but only where the connector offers that choice. These controls sit inside the two gates that Owners and Primary Owners set, the organization gate and the role gate. The third gate, where a member connects their own account, is by default in the member's hands.